**Vendor assessment form, completed: capacity terms for Claude**

**Is the published throughput a commitment?**
No. The limits published for the Claude API are the standard limits of each usage tier, the level that determines what an organization may use. They are upper bounds on allowed usage and are not guaranteed minimums. Anthropic intends them to reduce unintentional overspend and to share resources fairly among users.

**Can the limits be increased?**
Yes. An organization whose needs exceed the standard limits can request higher ones.

**At what level are limits enforced?**
The limits configured by the service are enforced on the whole organization. Our search team and our support team would work in separate workspaces of one organization, so their combined usage is what those limits see.

**Can we constrain a single team?**
Yes, at the workspace level. In addition to the service-configured limits, an organization can set user-configurable limits for its workspaces.

**Do the same rate limits hold if we buy through AWS?**
The rate limits documented for the Claude API apply to Claude Platform on AWS as well. Billing and limit management work differently on that platform, so they need their own review before we sign off.

**Is any requested feature missing on that route?**
Fast mode is not available on Claude Platform on AWS. The support team listed it as a requirement, so the AWS route does not meet their request as written.